**The four path pattern types in Claude Code `Read` and `Edit` rules**

`Read` and `Edit` permission rules for Claude Code's file tools use gitignore pattern syntax, and the start of the pattern sets where it is measured from:

- `//path` is absolute from the filesystem root: `Read(//Users/alice/secrets/**)`.
- `~/path` begins at the home directory: `Read(~/Documents/*.pdf)`.
- `/path` is relative to the settings source that defines the rule: `Edit(/src/**/*.ts)`.
- `path` or `./path` is relative to the current directory: `Read(*.env)`.

In project settings, `Edit(/src/**/*.ts)` matches `<primary working directory>/src/**/*.ts`.